While tidying a chatbot script, Olu notices that the list of function definitions appears in two requests: the opening one, and the one that reports a lookup's result. He is tempted to delete the second as a duplicate.

The Claude Cookbook's Python customer service agent recipe (April 3, 2024) keeps both. Its client-side tools, the functions Claude may ask the developer's code to run, sit in a list called `tools`. The recipe passes that list in the `tools` parameter of every Messages API call, including the follow-up calls that carry tool results. The call is identical each time:

```python
response = client.messages.create(
    model=MODEL_NAME, max_tokens=4096, tools=tools, messages=messages
)
```

Here `client` is `anthropic.Client()` and `MODEL_NAME` is `"claude-opus-5-5"`. Only the contents of `messages` change between the first request and the follow-ups. To match the recipe, Olu leaves `tools=tools` in both places.